An emergency medicine resident wants to hear from a doctor in her own specialty who has made clinical software with an AI tool, and ideally one who has also started companies. Graham Walker, MD, matches that description. He is an emergency medicine physician and the co-founder of MDCalc and Offcall, and he is a featured speaker in Anthropic's on-demand webinar "Claude Code for Healthcare: How Physicians Build with AI." Anthropic presents Walker as one of the healthcare professionals who use Claude Code and Claude Cowork to build clinical applications without extensive coding backgrounds. By watching the webinar, the resident can hear from him along with the other two featured speakers, cardiologist Michał Nedoszytko and Daisy Hollman of Anthropic's Claude Code team.